**Q: A chat failed to save in Claude for M365. Do the metrics tell Anthropic exactly how many bytes I have stored?**

No metric carries the storage byte counts. Two metrics sent to Anthropic cover saving problems, and both use coarse figures.

When the browser refuses to save a chat for lack of room, a metric carries how much the add-in has stored in the browser, in broad ranges rather than exact figures.

When the browser could not copy a conversation into storage, the metric for that carries two memory details: the device's RAM as the browser rounds it, and the memory limit for the add-in's scripts, given in 1 GB bands.